Open-source reviewer Amara checks out unfamiliar repositories every day. She has told Claude Code to refuse unlisted network hosts for sandboxed commands, and she wonders whether a settings file inside one of those repositories could quietly switch that off.

It can't. Claude Code reads `sandbox.network.strictAllowlist`, the key that denies hosts outside the allowlist instead of prompting, only from user settings (`~/.claude/settings.json`), managed settings deployed by an organization, and the `--settings` flag. A repository can't turn it on or off, so a project maintainer who wants it enabled can't do so through a committed file either.

```json
{
  "sandbox": {
    "network": {
      "strictAllowlist": true
    }
  }
}
```

Among the honored sources, one `true` is enough: when any of them sets the key to `true`, it stays on.